A product planner is drawing up a roadmap and wants a delivery date for standard create, update and delete operations on content that her server exposes to AI clients. She goes looking for a milestone to copy into her spreadsheet.

The Model Context Protocol (MCP) Filesystems Working Group handles this area, and its charter, last changed 2026-10-27, gives no such date. It lists two active work items:

- the SEP (an MCP proposal) titled "Filesystem Operations for Resources"
- taking up SEP-2571, Resource Submission for Agent Coordination, with its author

Each has the status "Ideating". The target date is blank for both, and the champion for both is still TBD. As of that version of the charter, she has a direction to track but no schedule to depend on.